Whether Claude triggers a given Agent Skill depends on a comparison between the incoming request and one piece of the Skill's metadata. An author therefore has to cover both the Skill's function and the situations that call for it in that text. A PDF Skill, for instance, says that it extracts text and tables, fills forms and merges documents, then adds that it applies when working with PDF files. The field holding this text is `description`.